**AWS is AWS, so refusal fallback support is identical across its options, yes?**

*We haven't settled between the Bedrock variants and Claude Platform on AWS, and I was treating them as interchangeable.*

They differ. Client-side fallback, the SDK middleware that retries refused requests on your chosen models, is in beta on the Messages API for all three, but the model counts aren't equal: eight on Amazon Bedrock, eleven on Amazon Bedrock (bedrock-runtime), and nine on Claude Platform on AWS. While the decision is open, build on one of the six models that all three list: Claude Fable 5.1, Claude Fable 5, Claude Opus 5.5, Claude Opus 5, Claude Sonnet 5.5, or Claude Haiku 5.5. Any other model needs a check against the specific option you choose.